Cutting off network access for code that the Claude Science desktop app ran in its local sandbox took one specific config.toml setting, and a look-alike key was easy to pick by mistake. The `network_isolated` key under `[sandbox]` did not govern this access. The key that did was `enabled`, set to `false` under the `[sandbox.network]` heading. This applied to the standalone desktop app, which is now closed, with Claude Science available in Claude.